# Review checklist for Python changes in the Long-Horizon Coding Agent Demo

Anthropic's `riv2025-long-horizon-coding-agent-demo` repository is archived and does not review pull requests, but anyone adapting its code can check changes against the conventions in its onboarding guide. Several concern `bedrock_entrypoint.py`, a root-level Python script of the harness that runs the agent.

**Does the change use the shared utilities?**

| Task | Use | Location |
|---|---|---|
| Allow a new shell command | `ALLOWED_BASH_COMMANDS`, the canonical allowlist | `src/config.py` |
| Run a git operation | `GitManager`, never raw subprocess calls | `src/git_manager.py` |
| Call the GitHub API | `GitHubIssueManager` | `src/github_integration.py` |
| Fetch from Secrets Manager | `get_secret()` | `bedrock_entrypoint.py` |

**Will new messages reach CloudWatch?** A `print()` call in `bedrock_entrypoint.py` writes to stdout and is invisible in CloudWatch, because only the `logging` module is hooked by OTEL (OpenTelemetry) auto-instrumentation. The file's logger is set up as follows, and messages should go through `logger.info()`:

```python
logging.basicConfig(level=logging.INFO, format='%(asctime)s [%(name)s] %(levelname)s %(message)s')
logger = logging.getLogger("agent.entrypoint")
```

**Are braces escaped in JSON built with f-strings?** Where `bedrock_entrypoint.py` constructs JSON inside a Python f-string, the JSON's curly braces have to be doubled as `{{` and `}}`. The guide records that this has caused bugs and asks for care when modifying the file.

**Does a new AWS or GitHub call fit the existing error pattern?** Most such operations use try/except with a fallback. The guide gives two reference cases: a failure of CloudWatch metrics lets the container continue, whereas a failed GitHub token fetch makes it exit with an error.